A chief operating officer hears that an agent can now assemble the fund's reporting pack for limited partners (LPs). He asks whether the finished workbook can go straight to investors once the agent is done.

The README for the Valuation Reviewer managed-agent template in Anthropic's anthropics/financial-services repository says it needs approval first. Under the label "Not guaranteed," it warns: "LP reports require IR and CCO sign-off outside this agent." IR stands for investor relations and CCO for chief compliance officer. Both sign-offs are required, and both take place outside the agent.

This fits how the README describes the template's job, which is to stage LP reporting. The `publisher` tier produces `./out/lp-pack-<fund>.xlsx`, and the existence of that file does not mean either approval has been given. His process still needs a step for IR and the CCO.